**The 31-day window for per-user token usage**

One request for per-user token usage in a Claude Enterprise organization can cover 31 days at most. If no end is supplied, the range stops at the present moment or 31 days after `starting_at`, whichever comes first. The end point itself is excluded. A timestamp like 23:59:59, which sits in the final second of a minute, counts as the start of the next minute at either end of the range. The optional parameter that sets this exclusive end on the legacy Claude API endpoint `GET /v1/organizations/analytics/user_usage_report` is `ending_at`.